**Q: I'm new to Claude Managed Agents. I created a session and nothing happened. How do I make the agent actually start working?**

A session is one running instance of your agent. Creating it provisions the sandbox and leaves it in the `idle` status, and work begins when you send it an event. That is the two-step route.

You can also do it in one call by passing `initial_events` on create, with up to 50 `user.message` or `user.define_outcome` events. The session is then created already `running`.

The create request accepts `agent` (an id string, a pinned object or an overrides object), `environment_id`, `title`, `vault_ids[]`, `resources[]`, `initial_events[]` and `budget`.